CoDesign's page in the Claude marketplace has a part headed "What's included". It shows the Codesign component, marked as running on the user's computer, and next to it the skills animate, api, brand, create, formats and guide. Each skill has a short description that says what it provides or when it should be used.